**How to Write a SKILL.md File**

These steps follow the skill-creator skill in Anthropic's financial-services repository. SKILL.md is the one required file in a skill, a package that extends Claude's capabilities.

**Step 1: Write the frontmatter.** The file needs YAML frontmatter with two required fields, `name` and `description`. These are the two fields as skill-creator itself fills them in:

```yaml
name: skill-creator
description: Guide for creating effective skills. This skill should be used when users want to create a new skill (or update an existing skill) that extends Claude's capabilities with specialized knowledge, workflows, or tool integrations.
```

According to the guide, Claude reads only these two fields when determining whether a skill gets used, so they must say clearly and comprehensively what the skill is and when it applies.

**Step 2: Write the body.** The required Markdown body holds instructions and guidance for using the skill. It loads only after the skill triggers, if at all. Where several approaches are valid, decisions depend on context, or heuristics guide the work, the guide recommends high freedom, expressed as text-based instructions.

**Step 3: Cut.** Assume by default that Claude is already very smart, and add only context it lacks. Ask of each piece, "Does Claude really need this explanation?" and "Does this paragraph justify its token cost?" Prefer a concise example to a verbose explanation.

**Step 4: Move detail out.** Keep essential procedural instructions and workflow guidance in SKILL.md. Shift detailed reference material, schemas and examples into references files, unless the information is truly core to the skill. Put each piece in one place, not both.